**Audit finding: federation rule admits every pod in the cluster**

*Scope:* Workload Identity Federation (WIF) from a self-managed Kubernetes cluster to the Claude API. A federation rule states which service account tokens may be exchanged for an Anthropic access token, and its `match` block holds the conditions.

*Observed configuration:*

```json
"match": {
  "subject_prefix": "system:serviceaccount:*"
}
```

*Issue 1: unlimited subject.* Kubernetes writes each token's `sub` claim as `system:serviceaccount:<namespace>:<service-account>`. The observed prefix fits every service account in the cluster, so any pod can obtain a federated Anthropic token.

*Issue 2: no audience condition.* Without an `audience` matcher, the rule also accepts tokens issued for the cluster's default audience. Every pod already has such a token projected.

*Remediation:*

```json
"match": {
  "subject_prefix": "system:serviceaccount:inference:inference-worker",
  "audience": "https://api.anthropic.com"
}
```

The corrected subject spells out both the namespace and the service account name and ends without `*`. The rule now requires an audience, and the pod's projection has to request the identical value:

```yaml
- serviceAccountToken:
    audience: https://api.anthropic.com
    expirationSeconds: 600
    path: token
```

With the value set on both the rule and the projection, Anthropic rejects default-audience tokens.

*Follow-up:* The owners explained that the wildcard was meant to serve a second namespace as well. A `match` block should stay at the narrowest scope that the use case allows. The second namespace therefore gets its own federation rule and its own Anthropic service account, and the existing rule stays pinned to `inference`.